Lena administers servers for a small logistics firm and doesn't want her coding assistant downloading things from the shell. She plans to block `curl` and `wget` by name and consider the matter closed.

In Claude Code's Manual mode, most tools that make network requests already need approval by default, and `curl` and `wget` prompt before running. Lena has three responses available. She can approve a single run, she can add an allow rule if she wants the command to pass in future, or she can list the commands under `permissions.deny` to stop Claude from running them. An allow rule looks like this:

```
Bash(curl *)
```

Her plan has a gap: a deny rule matches the command as written. For network enforcement that doesn't depend on the command's text, she needs sandbox network isolation, part of the sandboxed Bash tool configured with `/sandbox`.